**Q: Can someone give me a curl command for deleting a chat file via the Compliance API?**

This command calls the Delete file endpoint of the Claude API's Compliance API:

```bash
curl https://api.anthropic.com/v1/compliance/apps/chats/files/$CLAUDE_FILE_ID \
    -X DELETE \
    -H 'anthropic-version: 2026-10-21' \
    -H "Authorization: Bearer $ANTHROPIC_COMPLIANCE_API_KEY"
```

Set two shell variables first. `CLAUDE_FILE_ID` holds the file's tagged ID, such as `claude_file_abc123`, and `ANTHROPIC_COMPLIANCE_API_KEY` holds your key, which is sent as a bearer token. The `-X DELETE` flag sets the HTTP method. Run it only when you are sure of the ID: the command permanently deletes that file, and the operation is destructive and cannot be undone.